**Q: Writing a config that maps each cloud provider to a model string for Claude Opus 5.6. Which entries differ?**

A: Only the Amazon Bedrock entry differs:

| Platform | Model ID |
| :--- | :--- |
| Claude API | `claude-opus-5-6` |
| Claude Models on Google Cloud (Google managed) | `claude-opus-5-6` |
| Claude Models on Google Cloud (Anthropic managed) | `claude-opus-5-6` |
| Microsoft Foundry | `claude-opus-5-6` |
| Claude Platform on AWS | `claude-opus-5-6` |
| Amazon Bedrock (bedrock-runtime) | `global.anthropic.claude-opus-5-6` |

Two details are easy to miss. Claude Platform on AWS and Amazon Bedrock are separate entries, so a single "AWS" key in your config would be wrong for one of them. And on Microsoft Foundry, Claude Opus 5.6 requires the **Hosted on Anthropic** hosting option.